"The log says authenticated, so the gate-equipment tracker is live," an engineer tells an airport ground-handling team. The claim goes further than the evidence.

In a Claude Enterprise MCP tunnel running on Docker Compose, a `relay authenticated` line in the `tunnel-client` log establishes one thing: Anthropic accepted the connect token, the credential stored in `data/connect-token`. The line should also list your route names, the names you gave each MCP server in the configs.

```bash
docker compose logs tunnel-client | grep -E "relay authenticated|at capacity"
```

The line says nothing conclusive about the tunnel domain or the server certificate, and either could still be wrong. Only a real tool call through the tunnel proves those are correct. To make one, a member of the organization signs in to the server's connector in claude.ai and asks Claude to use one of its tools.